The work item's secret is the credential of a per-session production container on a self-hosted Claude Managed Agents server. The server accepts it for that one session only. Store it in a file that nobody but the container's user can read, and give the file's path in `ANTHROPIC_WORK_SECRET_FILE`. The secret is passed in place of `ANTHROPIC_ENVIRONMENT_KEY`, which must not enter the container: the server honors the environment key for every session in the environment, far more than a single session's container needs.